**Q: My understanding is that the Claude Platform's browser use tool just clicks on screen coordinates from a screenshot, only inside a browser. Is that all it does?**

No. The browser use tool extends computer use, the capability that lets an agent operate software from screenshots, to the web, and it adds a second input. Alongside the screenshot, the agent reads the structure of the page, so it acts on a specific field or button rather than a position on screen.

Anthropic says this page structure lets agents target web elements more reliably than with pixels alone. The browser use tool also uses the same multi-action turns as the updated computer use tool, which means Claude can take several actions per turn instead of one per model call.